Inside a Claude API error body, the `error` object has a `type` key that names the kind of failure:

```json
{
  "type": "error",
  "error": {
    "type": "invalid_request_error",
    "message": "max_tokens: Field required"
  }
}
```

Other names in the same family include `"authentication_error"`, `"rate_limit_error"` and `"overloaded_error"`. SDK users get this error type name from the `.type` property that all `APIStatusError` subclasses expose, spelled `.errorType()` in Java and `.Type()` in Go.